Commercial rates in the Claude for Manufacturing config profile are the labor rate, the burden rate, the margin rules and the downtime cost per hour derived from them. All are commercially sensitive, yet the plugin stores them and does not handle them as credentials. A credential is used opaquely and never displayed, whereas a burden rate has to be multiplied by hours and shown. Both the cost-basis sheet from `quote-build` and the priced downtime from `daily-production-report` depend on reading the actual value.